An IT administrator, Gwen, sees that her team's agent checks a hash on every instruction file it downloads from a vendor's server. She is ready to mark those files as safe because the hashes always match.

A match proves less than that under SEP-2640, the Model Context Protocol (MCP) Skills Extension (created 2026-04-23, Final). Servers list their skills (directories with a `SKILL.md`) along with a digest for each file, but these digests are not a security boundary. They are unsigned, and the server that supplies the content also supplies them.

What they confirm is consistency between the listing and what was fetched. They cannot establish that the content is trustworthy, even at the moment a user approved it, because the server authors both listing and body. They offer no defense against the server itself, and they will not reveal an intermediary that rewrites content and digest together.